Running the desktop Code tab with an Anthropic Console API key on the Claude API, through a self-hosted LLM gateway, or on a supported cloud provider is possible with Claude Desktop on 3P. An administrator, or the user within the app, can also configure gateway routing. These routes are the reason that one entry among the Claude Code features needing a claude.ai sign-in is only partly bound by that requirement: Claude Code Desktop.